Inductive Bio is a plugin in the Claude marketplace, found at claude.com/marketplace/plugins/inductive-bio. Its listing describes it as offering "state-of-the-art ADMET prediction models for drug discovery." ADMET is short for absorption, distribution, metabolism, excretion, and toxicity, and the listing page carries an "Add to Claude" link for the plugin.